A customer support lead is in an ordinary chat with Claude, drafting a reply about a delayed shipment. He wants Claude to come back to the matter in two hours, but he remembers that on an earlier version, follow-ups of this kind were available only in tasks.

The feature is reminders in Claude Desktop on third-party (3P), and where it works depends on the version. From 20.12914.0, a user can ask Claude in a task in the Claude tab to remind them of something or check on something later. From 20.24353.0, Claude can also set reminders in chats and in a scheduled task's run, which is one session of a prompt saved with a schedule.

On 20.24353.0 or later, the support lead can ask for the follow-up in his chat. Reminders are unavailable if the administrator set `scheduledTasksEnabled` to `false`.